**When a company isn't in the Common Room workspace**

A search that finds no Organization by exact or partial match means the company is absent from the Common Room workspace, but research can still go on. The next move is a lookup by domain in Prospector, Common Room's data covering companies outside the workspace. A user who gave nothing but the company's name is asked for its domain. This instruction to Claude comes from `account-research`, a skill in the partner-built Common Room plugin.